**I run a sync script that reapplies our desired plugin installation settings every night. Does it do any harm to send a value that's already set?**

Not when the target already holds that value of its own. With Set Plugin Installation Setting (`POST /v1/organizations/plugins/{plugin_id}/installation_settings/{target}`) in the Claude Enterprise Plugins API, such a write changes nothing. If an RBAC Group's own setting is already `required`, sending `required` again leaves things as they were. The words "of its own" matter, though. A Plugin that is still inheriting its marketplace's default doesn't hold that value itself, so writing the `organization` target ends the inheritance even when the value matches the default.